**I keep seeing plugins claim that AI alone isn't enough for SEO. What case does OpenSEO make for itself in the Claude marketplace?**

OpenSEO's listing in the Claude marketplace on claude.com puts its argument in one line: "Without quality data, AI gives generic advice." That is the plugin's own claim about why good data matters when an AI advises you on search engine optimization (SEO). The same listing says OpenSEO connects with integrations like Google Search Console and Google Analytics, and it offers tools for rank tracking, site audits, backlinks and competitor research.